A Python service behind a tabletop-miniature painting guide passes its lengthy paint-mixing instructions as a plain string. The developer wants long chats summarized automatically while those instructions stay cached.

On the Claude Messages API, threshold compaction (beta) handles the summarizing. To cache the system prompt apart from the conversation, `system` becomes a list of text blocks, with a `cache_control` breakpoint at the end:

```python
client = anthropic.Anthropic()
messages = [{"role": "user", "content": "How do I shade red armor?"}]
response = client.beta.messages.create(
    betas=["compact-2026-01-12"],
    model="claude-opus-5-6",
    max_tokens=16000,
    system=[{
        "type": "text",
        "text": "You are a miniature painting guide...",
        "cache_control": {"type": "ephemeral"},
    }],
    messages=messages,
    context_management={"edits": [{"type": "compact_20260112"}]},
)
```

With no `trigger` given, compaction starts at 150,000 input tokens. When it happens, the system prompt is read from cache and only the summary is written as a new cache entry.